For a bird-survey nonprofit, a developer built a status grid with one cell per active helper, plus a finish-time estimate. She asked for 400 field notebooks to be transcribed in parallel, and the grid never lit more than 64 cells.

That ceiling belongs to workflow runs in Claude Managed Agents (dynamic workflows, beta). A run executes a program that an agent wrote, and its agents work in session threads that the server creates as needed. One run has up to 64 threads working at once; at that point it creates no more until one finishes. Nothing has failed.

The API doesn't guarantee the number 64, so she makes the grid resize and stops hard-coding it in the estimate. The session's child-thread limit is not the cause, since a run's threads are exempt from it.